**Question:** I assume that with Valuecase MCP I'd still have to jump over to Valuecase itself to start a space from a template or set its properties. Correct?

**Answer:** No. The Valuecase App listing on the Claude marketplace says that these steps happen "all without switching tools." Valuecase MCP connects Claude to your Valuecase workspace, where digital sales rooms and onboarding spaces live. Through it you can spin up personalised spaces from templates, set custom properties, and filter your Spaces. All three actions are among those the listing says you can take without changing tools, so a templated space for a new customer can be started from the conversation with Claude.